**I want Claude to format my weekly report a certain way, and I also want it to keep a more casual tone all the time. Should I write one skill that covers both?**

Split them up, because they belong in different places. In unified Claude, where chat and Cowork share a single conversation, a skill is meant for steps that apply to one kind of task. Your weekly report format is a good fit: write the steps down as a skill, and Claude follows them whenever that task comes up.

Tone is a preference that should apply to every conversation, so put it in **Instructions for Claude** instead. You'll find that setting under **Settings > Your Claude**.